Whether an organization has a parent decides which remedies are open to it after a Claude Compliance API 403. Without a parent, a Claude Console organization cannot create a Compliance Access Key, so the remedies built on that key type are unavailable. Its route to the Activity Feed is a Console Admin API key, on the condition that the Compliance API was enabled when the key was created. An organization in this position is called a standalone Claude Console organization.